Two database URLs appear in the server values file at a drone-mapping startup, and the engineer loading a backup on Kubernetes can't tell which one to use.

For a restore of self-hosted Claude Managed Agents on Kubernetes, the connection string comes from `migrate.database.url`. If that isn't set, it comes from `database.url`. The string names the `<database>` and `<role>` used throughout the steps.

She makes three edits before passing it to `pg_restore`:

1. Change the database to `<database>_restored`, the second database that receives the backup.
2. Leave out any password, because the command prompts for it.
3. Point any certificate path at a copy of the certificate on the machine where she runs the command.

In her file `migrate.database.url` is set, so that is the value she starts from.